**Q: Our dashboard shows one pass rate for the Claude app we're tuning. A colleague says that hides things. Hides what?**

It hides why attempts scored zero. A safety refusal is not a capability failure, and an attempt that the harness killed is neither one, so averaging them into a single rate blends unrelated problems. Record a failure class for every attempt in the eval loop:

- refusal
- harness-or-serving error
- timeout
- genuine failure

Then report refusal-zeros (attempts that scored 0 because the model declined) separately from capability-zeros (attempts that were genuine misses). With the classes recorded, the final report can state how many failures were refusals, harness or serving errors and timeouts, and how many were real capability misses.